**Q: One of our users has been working in Claude Desktop on 3P on her new Mac for a week, under a different account name than on her old Mac. I can still copy her old folders over, right?**

No, use an export and import, for two separate reasons. First, copying Claude Desktop on third-party (3P) data needs the same OS user name and home-directory path on both devices, and hers differ. Second, a copy replaces the data on the new device, including her week of work there. An import adds to her existing data and replaces nothing. Either condition alone points to an export: she saves her data to a zip file on the old Mac and imports it on the new one, after an administrator turns on export and import.